The `prompt-audit` subcommand of the `/claude-api` skill has both billed and unbilled uses. It includes checks that are billed, and it can produce a full report and a diff for a Claude prompt. Its pattern tables also work read-only: they can be applied to a prompt with none of the billed checks run. `/claude-api latency-optimize` uses it in this lighter way, skipping the full report and diff, and briefly noting for each finding where it is, which pattern it matches and what edit is suggested.